**Reordering a Claude-drafted AI usage policy**

Reordering sections is a follow-up request that a user can make after Claude drafts a nonprofit's AI usage policy. It applies when the default structure of the draft feels too restrictive. Claude can rearrange the policy's parts, for instance so that approved uses of AI tools such as grant research and donor communications appear before the restrictions. Claude Academy describes this option in the tips of its "Generate an AI policy" use case.